**Changing an agent's instructions versus changing its model**

To reword what a Managed Agents agent is told to do, edit the Markdown below the closing `---` of its definition file, because that text is the system prompt. To switch its `model`, rename it through `name` or adjust its `tools`, edit the YAML frontmatter above that line, which holds the agent config. This split is the agent file format, as in `agents/summarizer.md`, read by `ant apply` in Anthropic's `ant` CLI 2.18.0 and later.

```markdown
---
name: Summarizer
model: claude-sonnet-5-6
---

You are a helpful assistant that writes concise summaries.
```